**I'm building a weekly inventory of what's in a Claude Tag Bundle with the Python SDK. Do I need my own paging loop, and will I only see credentials that my scripts created?**

No to both. Call `list` with the Bundle's `capp_` ID and iterate, and the SDK fetches more pages as needed:

```python
import anthropic

client = anthropic.Anthropic()

credentials = client.beta.organization.claude_tag.bundles.credentials.list(
    "capp_011CZkZjLP1cWxj5EtMmdgbq"
)

for credential in credentials:
    print(credential.id, credential.display_name)
```

The paginated list runs newest first, and it includes credentials that people added outside the API, such as in claude.ai. That makes it suitable for an audit and for finding a credential's ID. The Claude Tag API is in beta and open to Claude Enterprise organizations only.